`ZoomVideoSDKRawDataMemoryModeHeap` is the heap memory mode for raw data in the Zoom Video SDK for Linux. The `video-sdk/linux` skill, part of the partner-built Zoom plugin in Anthropic's knowledge-work-plugins repository, says to always use it. The value is assigned to three fields of the initialization parameters, one each for video, share and audio raw data:

```cpp
init_params.videoRawDataMemoryMode = ZoomVideoSDKRawDataMemoryModeHeap;
init_params.shareRawDataMemoryMode = ZoomVideoSDKRawDataMemoryModeHeap;
init_params.audioRawDataMemoryMode = ZoomVideoSDKRawDataMemoryModeHeap;
```